Tribe AI's go-to-market analyst is an agent that the company built with Claude. CEO Jaclyn Rice Nelson said in Anthropic's case study that she talks to it when she needs data, for example ahead of an investor meeting, where she might otherwise send Slack messages asking her team for things. She gave the reason in one line: "It's about preserving team focus."